**Could I crank Claude Haiku 5.5 up to `max` effort rather than pay for a bigger model?**

Measure before you commit. Use `xhigh` or `max` on Claude Haiku 5.5 only where your evals show a gain in quality, and at those levels compare its performance, cost and speed against Claude Sonnet 5.6.

Both levels require adaptive thinking on Claude Haiku 5.5, and `thinking: {"type": "disabled"}` returns a 400 error there. Omit the `thinking` field or request adaptive thinking in the Messages API body:

```json
{
  "model": "claude-haiku-5-5",
  "thinking": {"type": "adaptive"},
  "output_config": {"effort": "max"}
}
```

That fragment shows only the relevant fields. Choose a `max_tokens` with room for thinking, which counts toward the limit.